Aisha runs developer tooling at a small games studio. Her instructions for Claude are written, the supporting files are in place inside the team's Claude Code plugin, and she asks whether she can call the work done. By the implementation workflow of the skill-development skill in plugin-dev (anthropics/claude-plugins-official), three of the eight steps remain.

Step six is to validate: check the description, the writing style and the organization. Step seven is to test: verify that the skill loads on the expected triggers, the phrases a user would say when needing it. Step eight is to iterate: improve the skill based on usage. In practice Aisha rereads her SKILL.md for a third-person description and an imperative body, tries the requests her teammates are likely to type to see whether the skill loads, and revises it once people have worked with it.